**Questions and answers on the Bitmovin plugin in the Claude marketplace**

**What does the plugin's Verified label mean?**
Verified is the developer tier shown on the Bitmovin listing on claude.com. A plugin in this tier comes from a developer whose identity has been verified by Anthropic.

**How many skills does the listing show, and what are they called?**
There are six. For observability there are `bitmovin-observability-root-cause-analysis`, `bitmovin-observability-collector-integration` and `bitmovin-observability-ad-report`. For encoding there are `bitmovin-encoding-vod` and `bitmovin-encoding-live`. The remaining skill is named simply `bitmovin`.

**Which skill helps with a live stream?**
That is `bitmovin-encoding-live`. It takes a user through creating a Bitmovin live encoding and starting it, with SRT, RTMP and redundant RTMP as named choices.

**Is the live skill limited to those three choices?**
No. The same skill can also guide the user through a custom-built template, which is assembled from the use case the user describes in free text.

**Someone asked for a "VAST error breakdown". Where does that go?**
It goes to `bitmovin-observability-ad-report`, which lists that phrase among its triggers. Others are "weekly ad review", "ad funnel", "ad health check" and "ad ops report".

**What does that skill produce?**
The result is an ad operations report in snapshot style, prepared for a Bitmovin Analytics license.